**Aborts, tool errors and `interrupt()` in failure hooks (Python Agent SDK)**

An application that cancels a running tool with `interrupt()` in the Python Agent SDK finds the interruption message in the tool result, because the `PostToolUseFailure` hook is not fired in that case. For failures that do fire the hook, a callback can separate an abort that reached Claude Code from an error reported by the tool. The abort case sets the optional boolean `is_interrupt` to True on `PostToolUseFailureHookInput`.

```python
def was_abort(hook_input):
    return hook_input.get("is_interrupt") is True
```